Canopy's roadmap view, as specified in `prompts/canopy/BUILD_PLAN.md` in Anthropic's archived repository anthropics/riv2025-long-horizon-coding-agent-demo, places epics (a special issue type that groups child issues) on a horizontal timeline as bars. A bar's length equals the epic's duration from start to due date. Dragging a bar adjusts its dates, and resizing its ends changes the duration. The timeline zooms by day, week, month or quarter. Drawing dependency lines between epics is marked in the plan as a future feature.